**Free webinars and workshops for small business owners**

Free partner webinars and community-run workshops are part of the next leg of Anthropic's Claude SMB tour. Anthropic announced that leg together with a product release meant to help owners run and grow their business. That release consisted of new workflows and new integrations for the offering called Claude for Small Business.